`Could not find merge-base`, the Claude Code error that refuses an ultrareview when your branch and the base branch share no commit, has two fixes. If a different branch is your real base, pass it explicitly:

```text
/code-review ultra <branch>
```

If your clone might not have full history, fetch the rest of it and then rerun the review:

```bash
git fetch --unshallow origin
```